The `@claude steward` command is a comment you post on a github.com pull request to start PR Steward, a Claude Code feature. If PR Steward didn't start and your comment shows no 👀 reaction, there are two things to check. The comment must be a new one, not an edit of a comment that already existed, and the account that posted it must have write access to the repository.